Hosted on Anthropic is a hosting option for Claude models in Microsoft Foundry. A deployment that uses it sends prompts and completions to Anthropic's own infrastructure for inference. Administrators of Claude Desktop on 3P (third-party) with Microsoft Foundry select it when they configure the model deployment in Microsoft Foundry. The alternative is Hosted on Azure, which runs inference in an Anthropic-operated service on Azure infrastructure.